A research software engineer supporting a mathematics department wants to know which helper program the multi-agent proof skill executes, and how it is found when a path placeholder is left unfilled.

The `/math-proof:siege` skill of the math-proof plugin for Claude Code uses a bookkeeping script, `scripts/ledger.py`, in the skill's own folder. It is run as:

```
python3 ${CLAUDE_SKILL_DIR}/scripts/ledger.py
```

If that placeholder was not filled in, meaning the path before /scripts does not exist, the skill falls back to `${CLAUDE_PLUGIN_ROOT}/skills/siege/scripts/ledger.py`. If that one is unfilled too, it tells Claude to Glob for `**/skills/siege/scripts/ledger.py` under ~/.claude and use the absolute path, taking the newest when several match. In every case the script path is quoted in the command if it contains spaces.